# Timeline: When Each Part of a Skill Loads

The skill-creator guide, stored in the plugin-dev plugin of anthropics/claude-plugins-official, describes skills as modular, self-contained packages of specialized knowledge, workflows and tools. Like "onboarding guides" for a domain or task, they give Claude procedural knowledge that, in the guide's words, "no model can fully possess". That material does not all enter context at once. Skills use progressive disclosure, a three-level loading system that manages context efficiently.

**Always: the metadata.** The skill's `name` and `description`, about 100 words, stay in context at all times. These two fields from the YAML frontmatter of `SKILL.md` determine when Claude will use the skill. The guide therefore asks authors to be specific about the skill's function and the occasions for using it, and to choose third-person wording such as "This skill should be used when..." over "Use this skill when...".

**When the skill triggers: the body.** The body of SKILL.md loads at this point. The guide puts it at under 5k words.

**As Claude needs them: the bundled resources.** The third level covers the skill's scripts, references and assets. Its size is given as unlimited, on the grounds that scripts can be executed without being read into the context window.

**Sometimes, as an exception: a script's own text.** Bundled scripts are deterministic and token efficient, and they may run without being loaded. The guide notes that Claude may nevertheless have to read one in order to patch it or to adjust it for a specific environment.